# Decision guide: which Claude Desktop setting fits the need

The settings below belong to third-party (3P) deployments of Claude Desktop and were added or changed in v4.29.0 (2026-10-27).

**Your gateway exposes a model under an alias.** When Claude Desktop can't identify a Model ID, set `behavesAs` on its `inferenceModels` entry to name the Claude model behind it. The ID then gets that model's effort levels and limits. Weigh one side effect first: as soon as any entry sets `behavesAs`, sessions ignore `modelPicker` in people's own Claude Code settings.

**People should hear about a token limit earlier or later.** The limit itself comes from `inferenceMaxTokensPerWindow` and `inferenceTokenWindowHours`. The release added a warning in Cowork, Chat and Code at 75% use. Choose another threshold from 1 to 100 with `inferenceTokenWarningPercent`. At the limit the text becomes "Token limit reached", which nobody can close.

**One MCP server needs a different time limit than the rest.** Put `toolTimeoutSec` on that local or remote `managedMcpServers` entry. It accepts 5 to 3,600 seconds per tool call and stands in for `mcpToolTimeoutSec` on that server.

```json
"toolTimeoutSec": 600
```

**You have left `desktopHome` unset.** Version 4.29.0 made that state open Unified Claude at launches after 12:00 PM PT on November 10, 2026. The exception applied with Cowork on: a set `chatSessionRetentionDays` lacking an equal `coworkSessionRetentionDays` keeps the current view. Where an unset `desktopHome` with Cowork on starts opening Unified Claude, `chatTabEnabled` and `chatAdvancedFileAnalysisEnabled` have no effect, so neither is the setting to rely on there.